**Reference note: how binder-gauntlet adapts to the tools installed**

Anthropic's anthropics/life-sciences repository contains binder-gauntlet, a skill that checks de novo designed protein binders. Part A validates binding through eleven checks: A1 out-of-objective re-prediction, A2 monomer refold, A3 controls, A4 consensus rule, A5 function/epitope test, A6 specificity panel, A7 binding-dead mutants, A8 self-association, A9 native context, A10 pose persistence and A11 physics-lite interface metrics. Part B is a ten-item developability profile (B1–B10) computed on a CPU. Several entries change with the software at hand.

Without Rosetta or FoldX, the A11 metrics are labelled uncalibrated. Those metrics are buried solvent-accessible surface area (SASA), shape complementarity, interface H-bonds and salt bridges, buried unsatisfied polar atoms and interface hydrophobic fraction.

Short molecular dynamics (MD) is optional in A10, which reports how well interface contacts persist and how widely pose RMSD spreads across seeds and predictors. The skill's authors know of no published evidence that MD raises hit rates beyond A1-type filters, so it serves only to raise red flags.

For aggregation-prone stretches, B4 uses a sliding-window heuristic, or a dedicated predictor such as Aggrescan3D, CamSol or TANGO when one is installed and licensed where required. It also records low-complexity and poly-ion runs. The neighbouring items describe the surface: B2 gives pI, net charge at pH 7.4, the largest positive and negative patches and the interface His count (pH sensitivity), while B3 gives the largest hydrophobic patch and a SAP-like score separately for the binding face, which may be hydrophobic, and the free surface, which should not be.

Immunogenicity (B9) depends on an HLA-II epitope predictor. With one, Claude reports predicted epitope density against reference proteins; without one, the item goes under "not checked". De novo sequences have no defined "humanness", the computable levers are aggregation and epitope content, and the real assessment is in vitro.